**A teammate says Anthropic's "Build a tool-using agent" tutorial is just a hello-world with one function call, so I can skip it. True?**

Only the opening ring matches that description. The Claude API tutorial builds a calendar-management agent in five rings, each a complete program that runs standalone and adds exactly one concept. Ring 1 is a single hardcoded tool call to `create_calendar_event`. Rings 2 through 4 write the agentic loop by hand (call the API, check `stop_reason`, run tools, append results, repeat), growing into a production-shaped agent that handles multiple tools, parallel tool calls and errors. Ring 5 collapses all of it into the SDK tool runner, which the Python SDK exposes under its beta namespace as `client.beta.messages.tool_runner()`. That final version produces the same output as Ring 3 in roughly half the lines, with no manual loop.